To make a Slack channel inherit a Claude Tag setting again, a caller sends that setting as null, which clears it; to leave a setting as it is, the caller omits it. One refused value stops the whole change, and no setting from that request gets stored. Group direct messages accept no settings at all, so the Claude API answers 400 for them. This partial update is the beta Update Slack Channel endpoint, POST `/v1/organizations/claude_tag/slack_channels/{id}`.